A trial of Claude Opus 5 ended quickly at a school-timetabling vendor: the developer swapped it in for Claude Opus 4.8, changed nothing else, saw a higher cost per fixed bug, and switched back.

That trial covered only the default effort. Effort is a level picked per request on Claude Platform, and lowering it changes the comparison. On Anthropic's 478-problem SWE-bench Pro subset, priced as a customer is billed, Claude Opus 5 at its default did cost 21% more per solved task than Claude Opus 4.8. At `low` effort, however, Claude Opus 5 scored above Claude Opus 4.8's default for about 30% of Claude Opus 4.8's cost per solved task. The `low` figure comes from one run, and it applies to this benchmark.

A fairer retry adds a third arm, Claude Opus 5 at `low`, and compares all three on the vendor's own bug backlog.